A 400 error from the Claude API that names an unresolved server tool can come from text placed after your tool results. It arises when the assistant turn held both a client `tool_use` block and a directly called server tool whose `server_tool_use` block had no result block, because the added text ends the turn early. To continue such a turn correctly, put nothing in the `user` message except the client tools' `tool_result` blocks, and send the request with an unchanged `tools` array.